Teams that already manage identity, networking and governance through Azure can apply those same controls to Anthropic's Claude models. Authentication and billing also stay with the Azure mechanisms those teams already use, because the models run in the customer's own Azure environment. Anthropic calls this Azure-native arrangement Claude in Microsoft Foundry, hosted on Azure.